An 80% auto-compact warning threshold replaced the earlier 60% in the same Claude Code release that made invalid setting files easier to deal with: the `/doctor` command could now help find and fix them. That release also lifted a restriction on `--append-system-prompt`, which now worked in interactive sessions and not just with `--print` or `-p`. All three changes shipped in Claude Code 1.0.51.